**`betas` and `thinking` for updates plus reminders (Python)**

The `betas` and `thinking` arguments of `client.beta.messages.create` in the Python SDK let one request combine two beta features: thinking progress updates and turn-scoped system messages, which are instructions lasting until the next user message. `betas` lists both beta names, and `thinking` is adaptive with `display` set to `"updates"`. The call also passes `tools` and `messages`. Anthropic's example picks `claude-opus-5-6` with a `max_tokens` of 16000.

```python
response = client.beta.messages.create(
    model="claude-opus-5-6",
    max_tokens=16000,
    betas=[
        "thinking-display-updates-2026-08-18",
        "mid-conversation-system-clear-at-2026-08-21",
    ],
    tools=tools,
    messages=messages,
    thinking={"type": "adaptive", "display": "updates"},
)
```